**How can a list endpoint 404? `GET /v1/compliance/activities` has no ID in it, and all I get is `Not found`.**

A bare `Not found` from the Compliance API isn't about a resource ID. It means that the request didn't authenticate or that the path doesn't exist, and any endpoint can return it, lists included.

Check that you send a key in the `x-api-key` header and that it starts with `sk-ant-api01-` (a Compliance Access Key) or `sk-ant-admin01-` (a Console Admin API key). A Developer API key (`sk-ant-api03-...`) isn't accepted. If only one path fails while others succeed, verify that path.

The Security posture endpoint is the exception: a bare `Not found` there doesn't indicate failed authentication.